Anthropic's starting set of impact metrics for Claude Code is grouped into time, effort and volume. Time measures how quickly work ships: pull request (PR) cycle time from open to merge, and code review turnaround. Effort measures how much work each change takes: review iterations per PR, and review comments and rework per PR. Volume measures what freed-up capacity delivers: PRs per engineer, deployment frequency, and named bodies of work, meaning the specific backlog items shipped with that capacity. Anthropic describes these as directional reference points, not rules.